An architecture meeting at a ski resort operator stalls on a false choice. The operations agent, built on the Claude API, tracks lifts, grooming, staffing and weather from dawn to close, and three engineers each champion a different fix as though only one could be adopted.

On Claude Platform the approaches can be used together, since each solves a different part of the problem. Tool search cuts how many tool definitions are loaded, by deferring those marked `defer_loading: true` until Claude asks for them. Prompt caching amortizes the cost of the definitions that remain, though it leaves their token count unchanged. Context editing trims stale `tool_result` blocks, such as the morning's outdated wind readings, as the conversation grows. For a long-running agent like this one, all three layers can run at once, so each engineer's proposal goes into the plan.